A Slack query can come back with an excess of results or with almost none, and each problem has its own fix. An overlong result list is trimmed by adding filters: `in:` for a location, `from:` for a sender, or a date range. A sparse list is widened by dropping filters and trying synonyms or related terms. Both adjustments follow an opening query made of a simple keyword or natural language question. This is the "Start Broad, Then Narrow" advice of the slack-search skill, found in the Slack plugin of anthropics/knowledge-work-plugins.